**Q: Ugh, I missed an estimated payment deadline earlier this year. What will tax-season-organizer do with that, and will it tell me the penalty?**

The skill in Anthropic's Small Business plugin tells Claude to name the due date that passed unpaid and to show the catch-up amount on a line of its own, apart from your next payment. It will not give you a penalty figure. Claude flags that penalty and interest apply and leaves them to your accountant; the instruction is to never estimate them. If no quarters remain in the year, the amount is due with the return.